**Catching `ProtocolError` around `callTool`**

`ProtocolError` is the error that `callTool` throws in the Model Context Protocol (MCP) TypeScript client when the server rejects a call or the result doesn't match the tool's output schema. The "Build an MCP client" tutorial (MCP docs, 2026-07-28) converts it into a failed `tool_result` for Claude, since each `tool_use` block still needs a matching result. Errors of any other type are rethrown.

```typescript
} catch (error) {
  if (!(error instanceof ProtocolError)) throw error;
  toolResults.push({
    type: "tool_result",
    tool_use_id: toolUse.id,
    content: `Tool call ${toolUse.name} failed: ${error.message}`,
    is_error: true,
  });
  continue;
}
```